**Headers of the Download File endpoint**

`anthropic-version`, `anthropic-beta` and `anthropic-workspace-id` are the three headers listed for Download File (`GET /v1/files/{file_id}/content`), the endpoint in the Claude API's beta Files API that downloads a file's content. All three are optional. `anthropic-version` is a string, `anthropic-workspace-id` is also a string, and `anthropic-beta` is an array of values of the type `AnthropicBeta`.